Two decisions belong before any work is handed to an AI: how the collaboration will run, and which data you are comfortable letting the AI see. Settling them first leaves a scientist with personal rules for sharing and a grasp of the different ways to collaborate with AI. This advice comes from "Lay the groundwork" in AI Fluency for Scientists (beta), a Claude Academy course.